Changing which GitHub repositories Claude can write to or read through a Claude Tag Bundle is done with a POST request to `/v1/organizations/claude_tag/bundles/{bundle_id}/repositories`. The call works by replacement: it replaces the repositories covered by the Bundle's write access or read-only access. A 400 response is what the caller gets when the target is one of the Bundles that are managed in claude.ai. Among the Claude API's beta organization endpoints, this operation is called Update Bundle Repositories.